**Q: What does the MeisterTask MCP server actually connect, and does it work as soon as it exists?**

The MeisterTask MCP server is the link between a user's MeisterTask workspace and their AI assistant, as described in MeisterTask's listing in the Claude marketplace. Authorization comes first. The listing introduces every capability with the condition "Once authorized, your assistant can," so planning projects, searching tasks and notes, capturing meeting notes, summarizing work for standups, and editing Notes all depend on the assistant having been authorized. After that step, the assistant acts on the workspace through the server's tools, which have names such as `mt_notes_create` and `mt_labels_list`.